The value-creation-plan skill in Anthropic's anthropics/financial-services repository gives three cautions about how a post-acquisition plan is built and tracked. It calls management buy-in critical and says to co-develop the plan, not impose it. It says to track initiative-level P&L (profit and loss) impact rather than only top-line EBITDA, in order to know what is working. It also says to always pressure-test assumptions with operating partners or industry experts.